The finance lead at a pet-insurance quoting startup wants to look at usage herself instead of asking engineers for screenshots. An engineer grants her `roles/claude.viewer`, reasoning that looking is all she'll do, yet she still can't get into the Claude Console.

The quoting tool runs on Claude Models on Google Cloud (Anthropic managed), the Claude API run by Anthropic and reached through a Google Cloud project. There, Google Cloud IAM (Google Cloud's system of access roles) decides who opens the Claude Console. Among the three predefined roles, `roles/claude.admin` on the project is the only one that does. Moving her to `roles/claude.user` would change nothing.

```bash
gcloud projects add-iam-policy-binding my-project-id \
  --member="user:you@example.com" \
  --role="roles/claude.admin"
```

Her Google account's address replaces `you@example.com`, and the project ID replaces `my-project-id`. The role also includes everything `roles/claude.user` allows, plus the permissions checked on the Anthropic organization.